A knowledge manager keeps finding that one department has solved a problem another is still stuck on, because the lesson sat in someone's head or in a forgotten file.

Yusuke Kaji, Rakuten's General Manager of AI for Business, addressed this in his conversation with Anthropic about Claude Managed Agents. He said institutional knowledge today is fragmented across people, documents and systems. His argument was that when agents retain memory at scale, the organization itself learns, because every insight one agent gains becomes available to the entire system. "Individual learning becomes organizational learning instantly," he said. Kaji added that the new categories of work this opens are not just harder tasks. They are tasks that require the full breadth of what the organization knows.